**Features extended to Bedrock, Vertex, Foundry, and telemetry-off setups**

Claude Code users on Bedrock, Vertex, or Foundry, along with those who had turned telemetry off, were named in two changes on May 28, 2026. In version 2.1.154, pressing `←←` opened the agents view for them. They were also covered when a capability formerly gated by a feature flag was switched on permanently for everyone: streaming tool execution.